**Authorization server: value format**

**Authorization server** is an OAuth field on a Claude Desktop managed MCP server, shown in the Enterprise Admin Console when **OAuth** is set to **Bring your own client**. It accepts a JSON array, not a bare URL. The array holds the authorization server's `issuer` value, copied exactly as that server's metadata states it. Google's issuer, for example, has no trailing slash, so the entry must not add one:

```json
["https://accounts.google.com"]
```

For Box, the value is:

```json
["https://api.box.com"]
```